Download Plugin Version Archive, in Anthropic's Plugins API for Claude Enterprise, is limited to 300 requests per minute. The limit is counted for the organization in which the key was created; if the key has no organization of its own, it is counted for the parent organization. The allowance does not belong to this endpoint alone. All Plugins API `GET` requests and validation requests draw on the same 300 per minute.